Iterating on an MCP server's design is one aim of reading evaluation results. A developer also looks at which questions passed and which failed, reads what the agent (the Claude model that attempted the questions) said about the tools, and picks out areas for improvement. These four purposes are assigned to the report review step by the evaluation guide of the mcp-builder skill, whose `scripts/evaluation.py` generates that report. The skill is in Anthropic's anthropics/skills repository.